**Q: Are Claude Agent SDK agents just for running on my laptop? I'd like one in our build pipeline.**

They aren't limited to your own machine. Agents built with the Claude Agent SDK can be deployed to Docker, to the cloud and to CI/CD, so a build pipeline is a covered destination. Anthropic's Agent SDK documentation treats this under the topic of hosting.

The SDK comes in two languages: Python (`claude-agent-sdk`, for Python 3.10+) and TypeScript (`@anthropic-ai/claude-agent-sdk`, for Node.js 18.14+). One detail to check when you move an agent: if you see an authentication error such as `Not logged in` or `Invalid API key`, make sure the `ANTHROPIC_API_KEY` environment variable is set where the agent runs. The SDK doesn't load `.env` files automatically.